A systems engineer at a city library wants to add a new study room's bookable calendar to Zoom and remove one for a room that closed. She searches for a top-level path for room calendars and finds none.

In the Zoom Rooms Calendar API, calendar resources sit under a calendar service, so every resource path includes `{serviceId}`. The Rooms reference in the Zoom plugin for Claude (`anthropics/knowledge-work-plugins`) lists them relative to `https://api.zoom.us/v2`:

```
GET    /rooms/calendar/services/{serviceId}/resources               getCalendarResourcesByServiceId
POST   /rooms/calendar/services/{serviceId}/resources               addACalendarResourceToCalendarService
GET    /rooms/calendar/services/{serviceId}/resources/{resourceId}  getCalendarResourceById
DELETE /rooms/calendar/services/{serviceId}/resources/{resourceId}  deleteACalendarResource
```

She lists the service's resources with the first call and adds the study room's resource with `POST`. To retire the closed room, she fetches its resource by ID to confirm it, then sends `DELETE`. The exact scopes come from each operation's Zoom API Hub page.